A vineyard cooperative's harvest-logging tools present a certificate signed by the cooperative's own authority. The developer has two jobs, trusting that authority and permitting the host, and wonders which to do first.

For self-hosted Claude Managed Agents, trust comes first. When a private certificate authority signed the certificate of an MCP (Model Context Protocol) host, the sequence is:

1. Save the authority's certificate as `ca.pem`.
2. Give it to the self-hosted server.
3. Allow the host in the settings file.
4. Apply that change.

Before creating anything for step 2, look for existing trust settings. On Kubernetes, if the server values file already sets `server.trustedCA.configMapName`, add the certificate to that ConfigMap's `ca.pem`. On Docker Compose, if `.env` already sets `SSL_CERT_FILE`, add the certificate to the file it names. A new ConfigMap or mount is for installs where those values aren't set.